**Side questions in a pane, approvals in the conversation**

Marcus is learning a legacy payroll codebase in a local Code session. He wants to ask several small questions while the main work stays in view, and he keeps glancing above the message box for permission prompts that no longer show up there.

Claude Desktop v2.42304.0 (2026-10-15) changed both things, neither of them yet in third-party deployments at that release. In local sessions, `/btw` opens a side chat in a pane beside the session, with a tab for each side chat. Marcus can keep one tab about a date function and another about a config file.

Permission requests and questions moved from above the message box into the conversation, so he answers them there.